A chess platform's developer dumps all of Claude's host rules from the API and traces one request by hand, from channel to workspace to organization. The trace predicts one outcome, and Claude gets another.

The developer should look at `read_only` on each entry. In Claude Tag (API in beta, Claude Enterprise organizations only), Agent Proxy in an Anthropic-hosted environment normally stops at the first level with a matching domain entry or Bundle credential. A read-only entry is one with a setting that the API can't set, and one such setting is the entry's own priority, which changes its place in the order of precedence. The API doesn't show that priority.

An entry with `read_only` set to `true` can therefore defeat a level-by-level trace. The API can read it, but an update or delete returns `400` with `domain_read_only`.